**Glossary: five terms for reasoning about Claude task budgets**

Task budgets are a beta feature, enabled with the header `task-budgets-2026-03-13`, on the Claude API, Claude Platform on AWS, Claude Models on Google Cloud and Microsoft Foundry. Supported models include `claude-opus-5-6` and `claude-sonnet-5-6`.

**Task budget.** An advisory token allowance, set as `task_budget` inside `output_config`. It is measured in what the model sees: thinking, tool calls, tool results and text. The size of the request body is not the unit, so a payload swollen by resent conversation is not subtracted whole each time.

**Agentic turn.** Everything Claude does in response to one user message that has no tool results in it. One turn may need several requests. Anthropic illustrates this with a repository security audit: an opening request holds the user message, and two more each repeat the history and add a tool result. A single countdown spans all three, starting at 100,000 and passing roughly 95,000, 88,200 and 81,000.

**Resent history.** Messages from the current turn that the client transmits again. Each is charged once. The audit's user message traveled three times and its first assistant message twice, yet the turn used 19,000 of its 100,000 tokens.

**Client-side compaction.** Application code summarizing or otherwise rewriting the message list between requests. Afterward, the server has no memory of how much budget was spent before the rewrite.

**`remaining`.** The optional `task_budget` field that carries the unspent amount forward; it defaults to `total`. Sent on the request after a client-side compaction, it makes the countdown resume where it stood rather than return to `total`. A loop that submits the entire uncompacted conversation every time should leave the field out and let the server keep count.